Email and the office suite are separate connector categories in the finance plugin of Anthropic's knowledge-work-plugins repository, and plugin files refer to them as `~~email` and `~~office suite`. They are the only two categories for which CONNECTORS.md names no other options beyond the included server. They also share that server: for both email and office suite, the finance plugin includes Microsoft 365.